# Troubleshooting: Claude Code won't start or won't sign in after a managed settings change

**Situation.** You pushed new managed settings (the policy your organization deploys to every developer's machine), and developers now can't launch Claude Code or can't log in. An invalid value in one of a few keys can cause this. Run `claude doctor` on an affected machine to list each invalid entry with its source and field.

**Claude Code doesn't start.** Inspect `allowedProviders`. If the key is present and its value is invalid, Claude Code enforces an empty allowlist, which refuses every API provider until the value is repaired. One unrecognized provider name inside a valid list is handled separately: Claude Code drops that entry, reports it, and enforces the others.

**No organization can log in.** Inspect `forceLoginOrgUUID`. While its value is invalid, login is permitted for no organization at all. The related key `allowedAdminConsoleOrgUUIDs` has its own fallback and reads as an empty list until corrected.

**`/login` refuses a cloud gateway sign-in.** Inspect `gatewayInternalNetworks`. When an invalid value for this key comes from the highest managed source on the machine, `/login` refuses new cloud gateway sign-ins there until the value is fixed. Running `/status` in the terminal and reading the `Setting sources` line shows which managed source Claude Code selected.

**What you can rule out.** An invalid `requiredMinimumVersion` or `requiredMaximumVersion` is not the cause of a lockout. Both keys fail open by design, meaning Claude Code discards an invalid value and doesn't enforce it. Fix them anyway, since the version requirement you intended isn't in effect while the value is being dropped.